For an hourly Bitcoin price forecast with its history and source markets, Claude has `get_btc_forecast`, `list_btc_forecast_history` and `list_btc_forecast_markets`. For wallets ranked by Smart Money Score, their buying and the net flow of large trades, it has `list_smart_money_leaderboard`, `list_smart_money_trades` and `get_smart_money_flow`. Both sets belong to the Polywhaler plugin, which covers Polymarket and Kalshi and describes its scores as algorithmic estimates rather than financial advice.